**Can I give Claude a permanent rule for contract reviews, like never letting an unlimited liability clause slip by?**

Yes, through project instructions. Projects in Claude let you set instructions that Claude follows in each chat within the project, so a rule written there stands for every contract review you run in it. For your case, the instruction could read "always flag unlimited liability clauses." You can steer emphasis the same way, with an instruction like "prioritize payment terms in your analysis." These rules can sit alongside uploaded context in the same project, such as your contract standards, deal-breakers, and review criteria.